Alerting that triggers only on failures has a blind spot: tests that simply stop running produce no failure, so no page goes out. Tracking how many tests actually execute is the fix proposed for that gap in a fictional incident thread shipped with the On-Call Kit (anthropics/oncall-kit). In that thread, the test fixture INC-2005, a drop in executed tests went unalerted because the team's alerts covered failures and ignored absence, and an engineer puts executed-count tracking on the wishlist.